**My marketplace add was refused for not matching its `extraKnownMarketplaces` entry. I'm fine with the source in settings, so do I still need to add the marketplace by hand?**

Possibly not. Claude Code registers marketplaces declared in settings on its own, so check before adding anything. In a Claude Code session, run:

```text
/plugin marketplace list
```

If the name appears in the list, the marketplace (a catalog of plugins) is already registered and there's nothing to add. If the list doesn't show it, add it with the source typed the way the `extraKnownMarketplaces` entry in your user or managed settings writes it, since a source matches only with the same type and the same value in every field.